`fopen()` produces a handle that the Claude Files API upload method in the Anthropic PHP SDK cannot take as it is. The handle goes through `FileParam::fromResource()`, and the resulting `FileParam` becomes the `file:` argument of `$client->files->upload()`. Import the class from `Anthropic\Core` first. Passing the raw handle to `file:` raises a `TypeError`. The call below needs SDK 0.43.0 or later and sends no beta header.

```php
use Anthropic\Core\FileParam;

$file = $client->files->upload(
    file: FileParam::fromResource(fopen('upload_me.txt', 'r'), contentType: 'text/plain'),
);
```